**Progress updates, thinking summaries, thinking titles: which Claude Platform option goes with which UI?**

Pick by what the user should see and when.

- **Progress updates** are short notes that supported models, such as Claude Fable 5.2, write between tool calls. They give a status line for each step with the reasoning hidden. On the Messages API they use `thinking.display: "updates"`, a beta setting that needs the `thinking-display-updates-2026-08-18` beta on each request.
- **A summary of the thinking** is the choice when the reasoning should be visible too.
- **Thinking titles** are the choice when you want a status line while Claude is thinking.

An interface that needs to explain why Claude reached a conclusion calls for the summary, since progress updates aren't reasoning. One that looks idle during the thinking itself calls for titles.